Stage managers use a theater cue-sheet web app backstage, where a bright white rectangle on screen is unwelcome. The developer dimmed the AI sign-in link by laying a color-inverting filter over it, which also distorted the logo.

Claude Platform OAuth, a prerelease Beta Service that can change, provides a dark Claude button for this case. The filter goes away, and the class `claude-button-dark` is added beside `claude-button` on the same element:

```html
<a class="claude-button claude-button-dark" href="/auth/claude">
  <!-- the logo <svg> goes here -->
  Log in with Claude
</a>
```

The extra class sets four variables:

```css
.claude-button-dark {
  --claude-button-fill: #141413;
  --claude-button-fill-hover: #262624;
  --claude-button-text: #FAF9F5;
  --claude-button-border: #73726C;
}
```

The result is a `#141413` background that becomes `#262624` on hover, with `#FAF9F5` words and a `#73726C` border. The logo stays `#D97757`, as on the light button.